**`bash_code_execution_tool_result_error`**

`bash_code_execution_tool_result_error` is the error type that the Claude API code execution tool returns for its Bash sub-tool. It appears as the `content` of a `bash_code_execution_tool_result` block, in the position a normal result would occupy. Its `error_code` field names the problem. In this example, the code `unavailable` means the tool is temporarily unavailable:

```json
{
  "type": "bash_code_execution_tool_result",
  "tool_use_id": "srvtoolu_01VfmxgZ46TiHbmXgy928hQR",
  "content": {
    "type": "bash_code_execution_tool_result_error",
    "error_code": "unavailable"
  }
}
```